**Code review: exposing the Claude Agent SDK agent server to teammates**

*Change under review:* a deploy script starts the hybrid (Tier 1b) server from the Claude Cookbook recipe "Hosting your agent", which wraps a Python Claude Agent SDK research agent, and the description proposes sharing port 8000 directly with the whole team.

```bash
cd hosting/docker && docker compose up --build -d
sleep 3
curl -s http://localhost:8000/health
```

**On the startup commands: approved.** These match the recipe. Compose builds the image and launches it in the background, and the `curl` call hits the health route, which should answer 200 with `{"status": "ok"}`.

**On sharing the port: changes requested.** `hosting/server.py` is about 100 lines of FastAPI with a narrow purpose: it takes follow-up messages and resumes the right session, a session being one stored conversation. Authentication is absent on purpose, and its docstring announces this. On `POST /sessions/{session_id}/messages`, the only route besides `/health`, the server checks that `session_id` is well formed, trusts whoever is calling, and returns 200 with SDK messages as a `text/event-stream`. Format validation says nothing about who sent the request.

**Suggested fix.** Put a gateway between callers and the container and let it authenticate requests. The recipe assigns auth to the gateway, and its Kubernetes tier (tier 3) shows where that component goes.

**On portability: no concern.** The description asks whether clients built against this Docker setup will break after a move to Modal or Kubernetes. All three tiers conform to the same two-endpoint contract, `GET /health` and `POST /sessions/{session_id}/messages`.